Before changing how a support agent is organized, a test lead wants cases that reveal when a change quietly breaks something, rather than cases that cover each topic.

In the support-desk example of anthropics/single-agent-loop-kit, seven tasks in `evals/golden.jsonl`, t13 to t19, are tagged `break-check` for that purpose. According to the answer key, t13 catches a dropped handoff from `account` to `returns`, t14 a lost rule about full addresses, and t15 a wrong pick. Tasks t16 and t19 are unhappy paths with a missing or nonexistent serial number, and t17 and t18 catch a lost thread over two turns.

All seven fail on any write the task did not ask for. The shortcut break is covered by t01 to t03, which grade date and status. The key admits coverage is still thin: no unknown order number, and only one loosely worded ask.